Stopping `bedrock_entrypoint.py` from falling back to the original author's runtime ARN takes three steps in Anthropic's archived riv2025-long-horizon-coding-agent-demo. All hardcoded fallback strings are removed, a Makefile variable builds the ARN from the region, account ID and runtime ID, and the `launch` and `update-runtime-env` targets pass it as a runtime environment variable. The repository's LEARNINGS.md gives the definition for that variable, `AGENT_RUNTIME_ARN`:

```makefile
AGENT_RUNTIME_ARN = arn:aws:bedrock-agentcore:$(CF_REGION):$(AWS_ACCOUNT_ID):runtime/$(AGENT_RUNTIME_ID)
```